`DELETE /v1/skills/{id}/versions/{version}` is the Delete Version operation in the Claude Platform Skills API. It deletes one specific version of a skill, located by the skill ID in `{id}` and the version in `{version}`. Deleting the skill itself is a separate operation, Delete Skill, with a shorter path.

```
DELETE /v1/skills/{id}/versions/{version}
DELETE /v1/skills/{id}
```

The first line above deletes a version, and the second deletes a skill.